Before a reorganization, Helen wanted Claude quiet across one Slack workspace, so she switched it off for that workspace. An hour later it replied in the finance channel anyway.

That is how Claude Tag's scope switches behave. A scope is Slack as a whole, a workspace or a channel, and turning its enable switch off stops Claude Tag there. However, a workspace or channel holding its own On setting stays on even when the scope above it is off. The finance channel has such a setting, so Helen opens its page and turns off Enable Claude Tag in this channel.

The same thing can happen one level up. On the Enterprise plan, launching Claude Tag setup for a single workspace turns on that workspace's own switch, so switching off Enable Claude Tag in Slack on the Slack page would leave that workspace running.